Security posture in claude.ai can be turned off, or it can be unavailable to an organization. Neither state deletes attestations, the records of how the organization stands on security controls. Anthropic keeps each attestation's fields and its comment, the saved written answer. For as long as the feature is off or unavailable, however, nobody can see or clear attestations or comments on the Security posture page.